**Image limits in the Claude API**

Four measurements matter when a Claude API request contains images: how many there are, how large each one is in data, how large each one is in pixels, and how many tokens each one counts as.

*Number.* One request may hold up to 600 images. The count covers all messages in the request together, so images in earlier messages count too. For models with a 200k-token context window, the ceiling is 100 images.

*Data size.* No image may exceed 10MB. The measurement is taken after base64 encoding, so the figure to check is the size of the encoded data and not the size of the original file.

*Pixel dimensions.* The maximum depends on whether the image travels alone. A request with one image allows a height and a width of up to 8000px each. When a request has multiple images, the maximum height and width is 2000px.

| Measurement | Limit |
|---|---|
| Images per request | 600 |
| Images per request, models with a 200k-token context window | 100 |
| Size per image, after base64 encoding | 10MB |
| Height or width, one image | 8000px |
| Height or width, multiple images | 2000px |

*Tokens.* An image counts as tokens according to its dimensions:

tokens = ⌈width / 28⌉ × ⌈height / 28⌉

The brackets ⌈ ⌉ mean that each division is rounded up before multiplying. For a picture 800px wide and 600px high, 800 / 28 rounds up to 29 and 600 / 28 rounds up to 22, which gives 638 tokens.